The sales team at a solar installer customized how Claude behaves in their own Slack channel. When a developer later tries to copy those tweaks to other teams by script, that channel's configuration is missing from the listing, and a direct request for it returns `404`.

The `404` doesn't have to mean that anything was deleted. Claude Tag manages some Bundles for itself, and the Claude Tag API (beta, for Claude Enterprise organizations only) hides them: they aren't listed, and requests for them return `404`. A channel's own Bundle is one example. Claude Tag creates it for a channel, and people change it in claude.ai.

The script can't read or edit that Bundle, so the developer has to get the sales team's tweaks through claude.ai. Tooling built on the API should also state that its list of Bundles excludes the ones Claude Tag manages.